# Three wrong assumptions about plugin updates in the Claude Tag API

In Claude Tag, a Bundle gives Claude tools in the Slack channels and workspaces that it's attached to, and it can load plugins (skills, hooks, and MCP servers, among other components) into Claude's sessions. The beta Claude Tag API manages a Bundle's plugin list for Claude Enterprise organizations. Each assumption below leads to a flawed plan.

**"We're on Claude Enterprise, so our pipeline can hand plugins to any team."** Enterprise status is required for the API, but it doesn't guarantee that additions work. Organizations with restricted changes can be unable to add plugins, and this possibility belongs in the plan before the pipeline gets built.

**"Where we store data has nothing to do with Slack plugins."** It can decide the outcome. Storing data outside the US is one of the things that places an organization among those with restricted changes. The same restriction makes removals riskier: after a plugin is dropped from a Bundle's list, such an organization might find that it can't add the plugin back. Because an update removes every plugin left out of the submitted list, a stale list can cause that loss by accident.

**"A change made by a script leaves no record."** A plugin change records an event. To learn which one, look it up among the Claude Tag Activity Feed events.

The corrections point to a practical order of work. First establish whether your organization has restricted changes. Then have the pipeline read the Bundle's current plugins and send the complete list with one ID added or left out. Expect the resulting plugin change to be recorded as an Activity Feed event.